# Questions and answers on store-level operations for Managed Agents memory

Memory stores are a beta feature of Claude Managed Agents that lets an agent carry information from one session to the next. These answers concern the store as a whole, not the memories inside it. Code is for the Python SDK, with `client` as the SDK client and `store` as an existing store.

**Which operations does a store support?**
There are six: `create`, `retrieve`, `update`, `list`, `archive` and `delete`.

**Does `list` return every store in the workspace?**
By default it skips archived stores. Setting `include_archived` to `true` brings them into the results. Java and PHP spell the option `includeArchived`, and C# and Go spell it `IncludeArchived`.

```python
for memory_store in client.beta.memory_stores.list(include_archived=True):
    print(memory_store.id, memory_store.name, memory_store.archived_at)
```

**What changes when a store is archived?**
Two things change: the store becomes read-only, and new sessions can no longer attach it.

```python
client.beta.memory_stores.archive(store.id)
```

**Can an archived store be made active again?**
No. None of the six operations reverses an archive, so confirm that no future session needs to attach the store before making the call.

**How is a store removed entirely?**
Call `DELETE /v1/memory_stores/{memory_store_id}`, which is `client.beta.memory_stores.delete()` in Python and `ant beta:memory-stores delete` in the CLI. The deletion is permanent and covers the store, all of its memories and all of its versions, the immutable snapshots that record each change. Archiving is far narrower, since it only stops writes and new attachments.

**Which beta header applies?**
Memory store calls use `agent-memory-2026-07-22` on the Claude API, Claude Platform on AWS and Claude Models on Google Cloud (Anthropic managed). Amazon Bedrock uses `managed-agents-2026-04-01` for them.